The maintainer of an open-source server library has many users whose tools pause in the middle of a call and wait for the user to answer. She is planning a release and wonders whether she has to delete that helper and break their code.

Model Context Protocol (MCP) proposal SEP-2322, Multi Round-Trip Requests (created 2026-02-03, status Final), does not require removal. SDKs MAY continue to support in-line `await`-style elicitation, where the server asks the user for information and waits before replying, for existing tools and backwards compatibility. They SHOULD, however, mark the pattern as legacy or deprecated.

She can therefore keep the helper and label it deprecated. Her library and examples also need to support the new style, in which a tool cannot assume one process handles both calls. SEP-2322 preserves the design as accepted, while the current MCP specification holds the authoritative requirements.